A university's IT developer maintains the Windows app that lecturers use to host Zoom seminars, and students sometimes ask to record on their own machines. He needs to see who is asking and to reply in code. In the Zoom Meeting SDK, the host receives such a request through `onLocalRecordingPrivilegeRequested(IRequestLocalRecordingPrivilegeHandler* handler)`. The handler's `GetRequesterId()` identifies the requester, `GrantLocalRecordingPrivilege()` approves and `DenyLocalRecordingPrivilege()` refuses. The example in the partner-built Zoom plugin (anthropics/knowledge-work-plugins) checks the pointer, prints the ID and leaves both answers commented out:

```cpp
if (handler) {
    std::cout << "Recording privilege requested by user: "
              << handler->GetRequesterId() << std::endl;
    // handler->GrantLocalRecordingPrivilege();
    // handler->DenyLocalRecordingPrivilege();
}
```

He can auto-approve by enabling the grant line or add his own decision logic.